A manufacturer links Claude to its machine-maintenance log through an MCP tunnel in Claude Enterprise. The team supplied its own server certificate when deploying with Helm. Asked which listed certificate entry belongs to the factory cluster, a developer reaches for the usual `kubectl` command that reads a secret.

With your own server certificate, a separate command replaces both the Helm and Docker Compose versions, on any deployment. The developer changes to the directory holding `ca.crt`, the certificate of the certificate authority (CA) that signed this install's deployed `tls.crt`, and prints its SHA-256 fingerprint:

```bash
openssl x509 -in ca.crt -noout -fingerprint -sha256 | cut -d= -f2 | tr -d : | tr A-F a-f
```

The resulting 64 hexadecimal characters show which CA under **Certificates** on the tunnel's page is the install's. On releases before 3.0.0, the Anthropic account team provides the fingerprint.